`aio-attribution-verification` belongs to the AEO & AI Overview Optimizer plugin that Automations.app lists in the Claude marketplace. The skill takes a captured statement from an AI Overview or AI Mode and audits whether the linked evidence actually supports it. Per the listing, it preserves the distinctions between four cases: citation, mention, omission and inaccurate attribution.